**Why do two activities from the same person show different email addresses?**

*My Security posture allowlist matches on `actor.email_address`, and one of her attestation edits alerted while the other didn't.*

On a Compliance API Activity Feed activity, `actor.email_address` is the address the person had when that activity was recorded. If her address changed between the two edits, each activity carries the one in use at the time, and an email-based list matches only the address you entered.

Key the list on `actor.user_id` instead. Store your attestation managers' `user_id` values in the SIEM, as the list that Anthropic's sample rule calls `allowed_user_ids`, and match like this:

```sql
type == "org_security_control_attestation_updated"
AND actor.type != "system_actor"
AND NOT (actor.type == "user_actor" AND actor.user_id IN allowed_user_ids)
```